**Q: What happens when the Manual mode shell command review in Claude Desktop flags something, or returns nothing?**

On Claude Models on Google Cloud (Anthropic managed), Claude Desktop 19.39161.1 or later has the inference provider review shell commands from Claude tab sessions in **Manual** mode. The two cases are handled differently.

A flagged command doesn't run, and Claude doesn't ask the user about it.

When a command gets no verdict, your `builtinToolPolicy` setting decides. By default the command runs, although Claude can refuse it if the request's content prevented the review, for example because the request was too long. If the policy sets `Bash` to `"ask"`, Claude asks the user before running the command.